**Q: An admin handed me a Bedrock bearer token and nothing else. Can a token like that work with the ordinary Anthropic SDK client?**

Yes. The standard `Anthropic` client can reach Claude in Amazon Bedrock, the Messages API on the `bedrock-mantle` endpoint, with two settings. Set `base_url` to `https://bedrock-mantle.{region}.api.aws/anthropic`, with your AWS region filled in, and supply the bearer token as `api_key`. In Python:

```python
import os
from anthropic import Anthropic

client = Anthropic(
    base_url="https://bedrock-mantle.us-east-1.api.aws/anthropic",
    api_key=os.environ["AWS_BEARER_TOKEN_BEDROCK"],
)
```

One limit applies: bearer tokens are the only authentication that this route supports. The standard client doesn't sign requests with AWS SigV4. If you later need signed requests, move to the dedicated client, which is `AnthropicBedrockMantle` in Python.